A law student comparing open-source agreements for a seminar has two questions about one of Anthropic's documents. Does a single signature reach work sent in later, and does the company promise anything back?

For the claude-code-playground Individual Contributor License Agreement (CLA) v2.2, both answers are yes. The signer accepts the terms for "Your Contributions (present and future)" submitted to Anthropic, PBC, so later submissions fall under the same terms as current ones. In return, Anthropic, PBC "shall not use Your Contributions in a way that is contrary to the public benefit or inconsistent with its bylaws in effect at the time of the Contribution." The timing matters for her notes: the bylaws that count are the ones in effect when the contribution is made.